An organization with HIPAA readiness turned on is excluded from this program, yet having an application accepted does not show that an organization can use it. Anthropic's Verification Portal can take submissions from organizations that a limit rules out. Checking the limits is therefore step 1 of applying for the beta Enterprise Frontier Safeguards (EFS) program.